What `system.message` does in Claude Managed Agents is append. The event's content joins the session's system context as a turn with `role: "system"`. The top-level system prompt, which the `system` field on the agent definition sets, is left exactly where it was and is not replaced. After the event is accepted, the session's system context holds both the original prompt and the added turn. Acceptance requires a supported primary model; Claude Opus 4.8 and later qualify, for example, while Claude Sonnet 5 does not.